**Skillfully's partners**

Skillfully, a recruiting company whose job simulations run on Claude, works with two kinds of partners according to Anthropic's case study. It partners with employers such as Ernst & Young and Athena to transform their hiring practices. It also partners with CUNY, America Needs You and American Student Assistance to open doors for historically underrepresented talent, and the platform particularly benefits job-seekers like first-generation college students.